**I'm porting an OpenAI Agents SDK agent with input and output guardrails to the Claude Agent SDK in Python. Where do the checks go?**

Both become plain functions called from your run function. Call the input check first and return before any client opens if it fails. Otherwise run `ClaudeSDKClient`, collect the events, and apply the output check to the final result, showing the override message in place of the answer on failure. Here `expense_options` is your `ClaudeAgentOptions`, and each check returns `(allowed, message)`.

```python
import re
from claude_agent_sdk import ClaudeSDKClient

def has_dollar_amount_check(user_input):
    if re.search(r"\$\d+", user_input):
        return True, None
    return False, "Please include a dollar amount."

def has_decision_check(result):
    # Permissive stem match; tighten for production.
    if re.search(r"\b(approv|flag|review)", result, re.IGNORECASE):
        return True, None
    return False, "No clear decision. Please resubmit."

async def run_claude(msg):
    allowed, rejection = has_dollar_amount_check(msg)
    if not allowed:
        return rejection
    messages = []
    async with ClaudeSDKClient(options=expense_options) as client:
        await client.query(msg)
        async for event in client.receive_response():
            messages.append(event)
    final = messages[-1].result or ""
    ok, override = has_decision_check(final)
    return final if ok else override
```